A warehouse team has an inventory bot whose code contains three copy-pasted request blocks, one after another, in the hope that three rounds of tool calls will be enough. The developer wants a single structure that stops at the right moment.

On the Claude API, that structure is the hand-written agentic loop. The `stop_reason` field is `"tool_use"` when Claude is waiting for a tool result, so it serves as the loop condition. This Anthropic Python SDK version continues from a first `response`, with `run_tool` as the team's own function:

```python
while response.stop_reason == "tool_use":
    tool_use = next(block for block in response.content if block.type == "tool_use")
    result = run_tool(tool_use.name, tool_use.input)
    messages.append({"role": "assistant", "content": response.content})
    messages.append({"role": "user", "content": [{
        "type": "tool_result",
        "tool_use_id": tool_use.id,
        "content": json.dumps(result),
    }]})
    response = client.messages.create(
        model="claude-opus-5-6",
        max_tokens=1024,
        tools=tools,
        tool_choice={"type": "auto", "disable_parallel_tool_use": True},
        messages=messages,
    )
```

Each pass runs the tool, feeds the result back and calls the API again. The loop ends once `stop_reason` is anything other than `"tool_use"`.